Platform availability for Claude Fable 5.2 on November 9, 2026 was wider than availability for its fast mode, the option for faster output at premium pricing.

| Platform | Model | Fast mode listed |
|---|---|---|
| Claude API | Yes | Yes |
| Amazon Bedrock (`bedrock-runtime`) | Yes | No |
| Claude Platform on AWS | Yes | No |
| Claude Models on Google Cloud (Anthropic managed) | Yes | Yes |
| Claude Models on Google Cloud (Google managed) | Yes | Yes |
| Claude in Microsoft Foundry | Yes | Yes, as a separate deployment |